An aquarium's developer finds a 503 as the final log line of a job that was removing an exhibit-redesign workspace, a Claude Enterprise project in the new projects experience. Nobody knows whether the project still exists.

When the last call to the Compliance API's Delete project endpoint returned anything other than 200, call Get project details. The key must have the read scope, `read:compliance_user_data`, and must cover the project's organization. There are three outcomes:

- **The project comes back:** it isn't deleted yet.
- **404, and a read such as List projects returned the project just before the delete:** it is usually gone.
- **403, or any other 404:** the response doesn't settle the question.

The developer adds a List projects call ahead of each delete, because without that earlier read a 404 shows nothing either way.